Tier monotonicity is the assumption behind the fail step of the model × effort cost walk for Claude apps. When tier k misses the eval's quality floor at effort e, every lower tier is presumed to miss at effort e too, and the walk steps right to higher effort. Once an incumbent exists (a passing cell with cost c*), rightward steps go only into cells projected under c* and are capped at one or two notches, since quality is too weakly monotone in effort to chase further.